**What gets a managed agent working**

Two things happen before any tool runs in Claude Managed Agents, which is in beta. A sandbox gets provisioned, and the environment (the configuration for where sessions run) determines how it is built. Next comes the agent loop, in which Claude reads the request and works out which tools the job calls for. Both steps are triggered by one action from the application: sending the session a user event, such as one of type `user.message`.